**Hi, I'm new to MCP standards work. Writing a full proposal looks like a big effort, and I'd hate to find out at the end that the direction was wrong. Is there a way to get a sanity check from the Core Maintainers first?**

Yes, it is called pre-review. SEP-3398 (accepted 2026-10-14), which defines the Model Context Protocol release cycle, makes it an optional step for discussing direction, dependencies, and major concerns before anyone invests in a complete proposal.

The request comes from a Working Group lead or a designated Core Maintainer, so talk to one of them. Scheduled pre-reviews take place within the Core Maintainer review window.

Treat the result as guidance only. A pre-review does not accept the proposal, and it does not reserve any scope in a release.